`agent_identity.issuer` (environment variable `CMA_AGENT_IDENTITY__ISSUER`, no default) is the `https://` URL that a self-hosted Claude Managed Agents server writes into the `iss` claim of agent tokens, the signed tokens of its agent identity feature. The feature becomes active once any of the agent identity settings is present, such as `agent_identity.token_lifetime`. From that point the issuer is mandatory. So is a location for the signing key, given through exactly one of `key_file`, `key_secret`, or `kms_key`.